**I usually have Claude Code open in two terminals on the same project. Can they both work from one to-do list?**

They can, through the environment variable `CLAUDE_CODE_TASK_LIST_ID`. Pick an ID and give the identical value to every Claude Code instance that should take part. The instances then coordinate on a single shared task list across their sessions. Run this in each terminal:

```bash
export CLAUDE_CODE_TASK_LIST_ID=billing-refactor
claude
```

One condition applies: the sharing works in sessions that have the Task tools. The ID is what links the instances, so make sure it matches exactly in both terminals.